Code Review, Claude's GitHub pull request review feature for Team and Enterprise plans, runs each review on Anthropic infrastructure in four stages:

1. **Find**: several agents examine the diff and the surrounding code in parallel.
2. **Verify**: the candidate findings are checked against the code, and false positives are filtered out.
3. **Rank**: the remaining findings are deduplicated and ranked by severity.
4. **Post**: the results are posted on the pull request.